Claude Opus 5.5 ran Surge AI's Chartography chart-reading benchmark six times at `low` effort on Claude Managed Agents, with server-side fallback off and a safety classifier judging every tool call. Three runs without an advisor scored 70, 68 and 68. Three runs with Claude Fable 5.1 configured as an advisor, a model available for consultation, scored 59, 63 and 63. For comparison, Anthropic ran Fable 5.1 alone at `high`, its default, on the same implementation and platform settings, and it averaged 80.0.